**My schema assumes every plugin share points at one user. Will that hold up?**

It will break on two of the three cases. A share in the Claude Enterprise Plugins API records who a member gave their own plugin to, and its `target` names one of three audiences: `organization` for every member, `rbac_group` for a group, or `organization_member` for one named person. Only the last matches your assumption:

```json
{ "type": "organization_member", "user_id": "user_01WCz9BvGLdMYRUMmcAxMWvW" }
```

Store the target's type alongside each row. If a job cares about one audience only, pass the `target_type` filter to `GET /v1/organizations/plugins/{plugin_id}/shares`. The call needs an Enterprise Admin API key with the `read:plugins` scope, and it applies to member-owned plugins only.